Market data from the Gemini digital-asset exchange reaches Claude through tools named for what they concern. Prices have `gemini_list_prices`, symbols have `gemini_list_symbols` and `gemini_get_symbol_details`, and tickers have `gemini_get_ticker` and `gemini_get_ticker_v1`. The order book tool is `gemini_get_order_book`, candles use `gemini_list_candles` and `gemini_list_derivative_candles`, and market trades use `gemini_list_market_trades`. The plugin that supplies them is Gemini MCP, found in the claude.com marketplace.